**How many policy changes does a strict site need?**

Consider a site that forbids inline styles, restricts form targets with `form-action`, and starts sign-in through a form. It has two things to do and one thing to skip. The CSS rules get copied into the style sheet. The address `https://auth.claude.com` gets added to `form-action`, as that is where the route redirects. Nothing is added for the logo, which lives inside the button's own element. Those three points cover how a Content Security Policy affects the Claude button in Claude Platform OAuth, a beta service.